A running coach app shows answers in a card of fixed size. "What pace is a 50-minute 10K?" gets one line from Claude Opus 4.8, while "Why have my race times stalled this year?" gets an analysis that overflows the card. The developer suspects that the two requests were configured differently.

The requests can be identical and still produce this. Claude Opus 4.8 does not default to a fixed verbosity. It calibrates response length to its estimate of the task's complexity, which usually means shorter answers on simple lookups and much longer ones on open-ended analysis. The pace question is a lookup, and the question about stalled times is open-ended.

A product that depends on a certain style or verbosity of output might need its prompts tuned. For this app, that means describing in the prompt the length and style that suit the card.